Fewer subagents per session is achievable by telling the model more about their price. Anthropic ran a short and a long cost-focused version of the tool text at `high` effort, and Claude Fable 5.2 started about half as many subagents with the long one. Test any such change on your own tasks, and make it in new conversations only, since changing `tools` on a resumed conversation can fail the prefix check. Besides cost, the subagent tool description should say which situations do and don't justify delegating and how to brief a subagent, tailored to your requirements.